`details_to_extract` holds six strings in this Python example, one for each key point that Claude should pull from a sublease agreement. Every string names a topic and lists its specifics in parentheses.

```python
details_to_extract = [
    "Parties involved (sublessor, sublessee, and original lessor)",
    "Property details (address, description, and permitted use)",
    "Term and rent (start date, end date, monthly rent, and security deposit)",
    "Responsibilities (utilities, maintenance, and repairs)",
    "Consent and notices (landlord's consent, and notice requirements)",
    "Special provisions (furniture, parking, and subletting restrictions)",
]
```

The list is an example of what a developer might want from a sublease summary, written down so that Claude has clear direction.